A command-line tool writes Git commit messages, and its author keeps a hand-edited dictionary of which Claude models can answer without reasoning first. Users who pass a model that is missing from it hit 400 errors.

The Models API can replace the dictionary. It reports, under `capabilities.thinking.types`, which values for turning off thinking a model accepts. With the Python SDK:

```python
client = anthropic.Anthropic()

info = client.models.retrieve("claude-haiku-5-5")

if info.capabilities:
    types = info.capabilities.thinking.types
    can_disable = types.disabled.supported
    can_between = types.between_tools.supported
```

The `if` confirms that `capabilities` is present before the code reads from it. The tool then sets `thinking.type` on its Messages API request to a value whose `supported` is true. Sending a value whose `supported` is `false` returns a 400 error. A model accepts one of the two values or neither, so the tool also needs a path for neither, and low effort fits there.